A developer who already has a Claude Console account or Claude API key set up in Claude Desktop may go on using it for Code tab sessions after an administrator restricts sign-in through Claude Code's managed settings. For a Claude Enterprise organization preparing for the HIPAA configuration, the missing step is on the desktop side. The Claude Desktop policy needs its own organization sign-in restriction whenever developers work in the Code tab, and the key to add there is `forceLoginOrgUUID`, the same one used for Claude Code.